How long may a tool take to answer? A developer at an animation studio needs to know, because her tool renders a preview of a scene on an internal machine before it returns anything to Claude. Simple scenes finish in one minute, and crowded ones take six.

Her server sits behind an MCP tunnel in Claude Enterprise, where a tool call can run for up to 240 seconds. The figure comes from the size and timeout limits for connectors. A one-minute render fits, and a six-minute render, at 360 seconds, does not.

She should design the tool so that each call finishes within 240 seconds. Shorter is also safer, because any call in progress can fail when the tunnel client's connections close, and a long call has more risk.